At a game studio, every developer keeps AWS keys on a laptop so that Claude Code can call Claude models on Amazon Bedrock. The platform lead wants those keys gone and one narrowly scoped identity making the calls.

Claude apps gateway fits. Developers sign in through the company's identity provider, and requests reach Bedrock through the gateway's IAM role, so no model credentials land on their machines. In Anthropic's AWS example (a working example, not a supported production deployment), the gateway runs on ECS under a dedicated task role, `claude-gateway-task`. Its trust policy, `ecs-trust.json`, names `ecs-tasks.amazonaws.com`. Its only permission is invoking Claude models, granted in `bedrock-invoke.json` through `bedrock:InvokeModel`, `bedrock:InvokeModelWithResponseStream` and `bedrock:CountTokens`.

```bash
aws iam create-role --role-name claude-gateway-task \
  --assume-role-policy-document file://ecs-trust.json
aws iam put-role-policy --role-name claude-gateway-task \
  --policy-name bedrock-invoke --policy-document file://bedrock-invoke.json
```

On EKS, the same policy goes on an IRSA (IAM Roles for Service Accounts) role.